**RTMS bot and Meeting SDK bot: media access and resource usage**

The Zoom RTMS (Real-Time Media Streams) bot receives audio, video, text, share and chat via WebSocket, according to the comparison in the Zoom plugin of Anthropic's knowledge-work-plugins repository. Its resource usage is listed as lower because it uses WebSocket only. The Zoom Meeting SDK bot gets raw audio, video and share via the SDK, and the comparison rates its resource usage as higher because it runs the full SDK.